Compliance API scopes, the group scopes `read:rbac_groups` and `write:rbac_groups`, and the audit scope `read:org_audit` are the three kinds of Enterprise Admin API key scope that can act beyond the organization where the key was made. Most scopes stop at that organization. The wider reach is conditional. For instance, a new key holding `read:org_audit` still covers only its own organization, and Compliance API scopes on a new key span all linked organizations only when the key is created at admin.claude.com.